**Q: I'm building a little inventory output of our Claude Managed Agents environments in Terraform and want something friendlier than IDs. Which fields carry labels and notes that people wrote?**

Three read-only attributes of the `anthropic_beta_environment` data source, part of the Anthropic Terraform provider, fit that purpose. `name` is a String with the environment's human-readable name. `description` is a user-provided String, and it is null when unset, so your output should allow for that. `metadata` is a Map of String that holds user-provided key-value pairs.

```hcl
data "anthropic_beta_environment" "example" {
  environment_id = var.environment_id
}

output "inventory" {
  value = {
    name        = data.anthropic_beta_environment.example.name
    description = data.anthropic_beta_environment.example.description
    metadata    = data.anthropic_beta_environment.example.metadata
  }
}
```